**My scheduled agent never started last night. Where do I see the reason?**

Look at the deployment run record. In Claude Managed Agents (beta, header `managed-agents-2026-04-01`), a scheduled deployment starts a session on a cron schedule, and every trigger attempt writes a deployment run. When session creation is rejected, the run has an `error` whose `type` gives the cause. Values include `environment_archived_error`, `agent_archived_error`, `vault_not_found_error`, `vault_archived_error`, `session_rate_limited_error` and `unknown_error`. That list is not complete, so keep a fallback branch if you switch on the value.

With the Python SDK, where `deployment` is the deployment object you created, this prints only the failures:

```python
for run in client.beta.deployment_runs.list(deployment_id=deployment.id, has_error=True):
    print(run.created_at, run.error.type, run.error.message)
```